Sailing forecasts from a marine-weather narration service have been generated without trouble for weeks. Then a new step that starts a Claude Managed Agents session fails with HTTP 403, while calls to the Messages API with the same token keep succeeding.

The service uses Workload Identity Federation: it exchanges an identity provider's JWT at `POST /v1/oauth/token` for a short-lived access token. The `oauth_scope` on the federation rule determines which Claude API endpoints that token can call, and a request to an endpoint outside the scope returns HTTP 403.

The `scope` field of the token exchange response shows what the matched rule granted. Here it reads `workspace:inference`, which covers Messages, Models, and the OpenAI-compatible chat endpoint. Managed Agents and their sessions fall under `workspace:developer`, so the new step needs a token minted under a rule with that scope.